A QA analyst testing a clinical data service sends four bad requests: broken JSON, a record with a required field left out, an update carrying a mismatched version tag, and a lookup for a record that was never stored. All four come back as 400, and she has to decide which are bugs.

By the fhir-developer-skill, Anthropic's FHIR API guide in the anthropics/healthcare repository, three of them are. `400 Bad Request` is for malformed JSON or a wrong resourceType, so only the first response is right. Missing required fields, invalid enum (value set) values and business rule violations get `422 Unprocessable Entity`. When the ETag sent in an If-Match header doesn't match, the answer is `412 Precondition Failed`, which the skill marks "NOT 400!". A resource that doesn't exist gets `404 Not Found`. Her expected results, in order, are 400, 422, 412 and 404.